Marta maintains developer laptops for a mid-sized agency and likes to know what a tool puts on a machine before she recommends it. A developer has asked her about Atlassian Teamwork Graph CLI, the Claude Code plugin that connects to Jira, Confluence, Bitbucket and other Atlassian products, and she has two questions: does the plugin ship an executable, and how does sign-in work? The listing answers both. The plugin installs a lightweight command-line tool (CLI), and no binary is bundled in the plugin itself. That CLI handles authentication via OAuth. In practice, the developer installs the plugin and then runs `/twg-setup` in Claude Code, which connects and authenticates with the developer's Atlassian account. The plugin targets Claude Code in the terminal or desktop.